# Incident review: a nightly sweep removed an administrator's plugin

This hypothetical review concerns a Claude Enterprise organization that manages plugins through the Plugins API with an Enterprise Admin API key.

**What happened.** A nightly job listed every plugin in the organization and called `DELETE /v1/organizations/plugins/{plugin_id}` (scope `write:plugins`) on each one missing from its build manifest. One of them was a plugin that an administrator had added in claude.ai.

**Impact.** The delete behaved like an administrator's delete in claude.ai. When the call returned, the plugin, all of its versions and their files had vanished from every read, and members were no longer served it. Nothing could undo the operation.

**Root cause.** The job treated "we did not build this" as "this is unwanted". The API's inventory also contains what members and administrators add in claude.ai.

**Corrective actions.**

1. The job now deletes only plugins it can prove it created. The plugin's `created_by` must be an `api_actor` whose `api_key_id` belongs to the pipeline. Any other value, `null` included, fails.
2. The same test runs on every version, across all pages of `GET /v1/organizations/plugins/{plugin_id}/versions`. A delete also destroys versions that other people uploaded, and a single version cannot be deleted alone. One failing version, even one with a `null` creator, blocks the automatic delete.
3. When an organization-owned plugin must be taken away but might return, the team withholds it. It sets the organization-wide installation setting to `not_available`, then removes each group setting listed by `GET /v1/organizations/plugins/{plugin_id}/installation_settings` or sets it to `not_available`, because a group's setting overrides the organization-wide value for that group's members. The writes go out one after another, never in parallel.

**Known gap.** Withholding does not stop a plugin that is already in a Claude Tag Bundle from loading there.